**Node.js requirement for the MCP Filesystem Server**

Node.js is required to run the Filesystem Server, a local Model Context Protocol (MCP) server used with Claude Desktop, and many other MCP servers depend on it too. The Filesystem Server needs Node.js 24 or later. To verify the installation, run this in a terminal or command prompt:

```bash
node --version
```

If Node.js is missing, download it from nodejs.org. The LTS (Long Term Support) version is recommended for stability.